Dropping one of Claude's responses from a Claude Messages API history, because it came back empty or was cut off by `max_tokens`, can leave two results of the same async tool call with no response separating them. Sending back-to-back progress updates (later results with `status: "running"`) creates the same situation. The API requires a response from Claude between any two results for one call, and without one it returns the 400 error `each tool_use must have a single result`.